Getting a share link or embed code for a Jotform form is one of four tasks with existing forms that a Claude marketplace listing names together. The other three are finding the form, previewing it, and editing its fields or notifications. The listing that makes these claims belongs to Form Creator, a plugin for Claude that works through a connected Jotform account.